Error text captured while validating an MCP OAuth credential in a Managed Agents vault has sensitive values scrubbed and may be cut short. The Claude API puts that text in `body` and reports through the boolean `body_truncated` whether truncation happened. Beside them sit `status_code` for the HTTP status and `content_type` for the `Content-Type` header value. In results of the beta `mcp_oauth_validate` endpoint, both `mcp_probe.http_response` and `refresh.http_response` use this four-field shape, named `BetaManagedAgentsRefreshHTTPResponse`.